**Letting members decide on approval for an MCP tool**

When a Claude for Government administrator wants members to choose for themselves whether Claude asks before using a connector tool on Claude Desktop, up to granting lasting approval, the organization must have no rule on that tool. For a tool already in the connector's **Tool policy**, deleting its row lifts the rule. From then on the policy doesn't block the tool or force an approval prompt. A tool in this state, neither on nor off, is an unlisted tool.